**Every message type carries `Beta` in the Go tool runner**

Since the Anthropic Go SDK's tool runner is a beta feature reached through `client.Beta.Messages`, the conversation handed to it is written with Beta-namespace types. To send Claude a user's question, wrap the text with `anthropic.NewBetaTextBlock`, wrap that block with `anthropic.NewBetaUserMessage`, and collect the result in a slice. The slice's type is `[]anthropic.BetaMessageParam`.

```go
messages := []anthropic.BetaMessageParam{
    anthropic.NewBetaUserMessage(anthropic.NewBetaTextBlock("Has order 1042 shipped?")),
}
```